Clicking a button in a previewed page and seeing no alert, confirm or print dialog is expected behavior in Cowork since 2026-11-03. A download from such a page also needs a recent click in the page before it can begin. The same update fixed hung previews, which used to linger under the following file's name or run on after closing. All of this came with Claude Desktop v4.16336.0 and applies to Cowork's HTML and SVG file previews.